**Does the backup model start the answer over?**

*Our web UI appends tokens as they arrive, and I'm worried users will see the intro paragraph twice after a switch.*

It carries on instead of restarting. Under server-side fallback, a beta on the Claude API (header `server-side-fallback-2026-07-01`) that retries a refused request on another model in the same call, the fallback model continues from the text that has already streamed. Your UI can leave everything in place and keep appending; there is nothing to remove when the `fallback` content block marks the handover.

One outcome calls for clearing the text. If the stream finishes with the stop reason `refusal`, no model answered, and the displayed text should be discarded.